**Q: What does `Resource belongs to another organization` mean, and will I always see it when something's off?**

It's an error that the Anthropic Terraform provider can raise after you switch organizations. Treat it as a possible stop, not a guarantee.

The case to watch is a plan that would create a resource again. If you apply such a plan after the switch, the original resource is left outside Terraform, no longer managed by your configuration.

So after changing `organization_id` and credentials, the absence of that error doesn't show the switch is harmless. Read the plan for create actions on resources you already have, and decide whether you accept leaving the originals unmanaged before you apply.